While researching her nonprofit's public profile, communications officer Hana notices that an AI-generated answer makes several claims about the organization and links a web page beside each one. She wonders whether those pages really say what the answer attributes to them.

That check is the job of `ai-citation-evidence-scoring`, one of the skills in SEO Toolkit & AI Visibility - Automations.app, a plugin in the Claude marketplace on claude.com. The listing describes its purpose this way: "Evaluate whether observed AI answer citations support actual claims."

Two kinds of input are listed. The first is dated answer screenshots or transcripts, which record what the AI answer said and when. The second is the referenced public sources, meaning the public material the answer cited. Hana would capture the answer with its date, collect the pages it pointed to, and provide both as the skill's inputs.